**`toggleMute` and `toggleVideo` for a Zoom Video SDK web app**

`toggleMute` and `toggleVideo` are the custom control examples in the custom video guide of the partner-built Zoom plugin for Claude. The first reads `stream.isAudioMuted()` and calls `unmuteAudio()` or `muteAudio()`. The second reads `stream.isCapturingVideo()` and calls `stopVideo()`, or else `startVideo()` followed by `renderVideo()` to redraw the local video.

```javascript
async function toggleMute() {
  const stream = client.getMediaStream();
  const isMuted = stream.isAudioMuted();
  if (isMuted) {
    await stream.unmuteAudio();
  } else {
    await stream.muteAudio();
  }
  updateMuteButton(!isMuted);
}

async function toggleVideo() {
  const stream = client.getMediaStream();
  const isVideoOn = stream.isCapturingVideo();
  if (isVideoOn) {
    await stream.stopVideo();
  } else {
    await stream.startVideo();
    await stream.renderVideo(myCanvas, myUserId, 1280, 720, 0, 0, 3);
  }
  updateVideoButton(!isVideoOn);
}
```